`rbac_group_id` is the tagged RBAC group identifier (`rbac_group_...`) on a row from the beta Get Skill Usage endpoint for Claude Enterprise, spelled the same way as in the spend-limits API. It appears only when the request grouped by that dimension:

```
GET /v1/organizations/analytics/skills?group_by[]=rbac_group_id
```

`rbac_group_name` accompanies it with the group's resolved display name when name resolution is available. The name is null if the group has been deleted or its name could not be resolved, which leaves `rbac_group_id` as the stable key.